Dana, a freelance bookkeeper with a Claude Pro subscription, was told by a friend to flip the switch that lets Claude run code before trying packaged task instructions. She scrolled through her settings looking for the exact words her friend used and couldn't find them.

The switch she needs is the one that skills depend on. Skills are directories of instructions, scripts, and resources that Claude loads for specific tasks, and they run in Claude's code sandbox, so **Code execution and file creation** must be on. On Free, Pro, Max, and Ultra plans, Dana controls it herself under **Settings > Capabilities**, at https://claude.ai/settings/capabilities. The same setting can also carry the label **Create and edit files**, which may be why her search came up empty. Whichever of the two names she sees there, turning it on meets the requirement.